Up to 128k tokens of output and a context window of 1M tokens were available to developers who moved off Claude Sonnet 4.6 to its successor on June 30, 2026. The tools and Claude Platform features they already used carried over, apart from Priority Tier, which the newer model did not offer. An application that relied on Priority Tier therefore had a gap to consider before switching its model ID to `claude-sonnet-5`, the ID of Claude Sonnet 5.